**Q: I have a pruning script that finds stale memories in a Managed Agents memory store and removes them. On Claude Platform on AWS, would `ListMemoryStores` plus `DeleteMemoryStore` be the pair to grant?**

Grant `GetMemoryStore` and `UpdateMemoryStore` instead. Finding memories with `GET /v1/memory_stores/{id}/memories` is checked against `GetMemoryStore`, as is listing memory versions, and `ListMemoryStores` covers neither. Removing one memory with `DELETE /v1/memory_stores/{id}/memories/{id}` is checked against `UpdateMemoryStore`.

`DeleteMemoryStore` authorizes a single route, `DELETE /v1/memory_stores/{id}`, which deletes the store itself, so a pruning script shouldn't hold it. Note that `UpdateMemoryStore` is broader than deletion. The same IAM action allows creating and updating memories, and redacting a memory version with `POST /v1/memory_stores/{id}/memory_versions/{id}/redact`.